Seven tools come with one hotel booking plugin in the Claude marketplace. Two have lookup in their names, `hotel-lookup-by-name-and-coordinates` and `hotel-lookup-by-google-place-id`. Four more are `hotel-search`, `hotel-details`, `hotel-photos` and `hotel-availability-lowest-direct-rate`. The remaining one is `create-context`. Together they make up the full tool list of DirectBooker, the plugin that can be added to Claude for hotel search, availability and reservations.